**Who does the grading once I set an outcome in Claude Managed Agents, and when does the revising stop? I assumed I'd write that loop myself.**

You don't write it. After the session receives your `user.define_outcome` event, the Managed Agents harness scores every iteration against the rubric you supplied, and the agent keeps revising until its work passes. Your part is writing the criteria.

The number of iterations comes from the optional `max_iterations` field on that same event. Omit it and the value is 3. The highest value allowed is 20, so `max_iterations: 5` and `max_iterations: 20` are both valid, while anything above 20 is over the maximum. Send this event in place of a `user.message` kickoff, never together with one.